**`resp.Content.Select(...).ToList()` in a compacting conversation (C#, beta)**

`resp.Content.Select(b => new BetaContentBlockParam(b.Json)).ToList()` builds the content for Claude's turn in the history of a multi-turn conversation that uses beta compaction. The Anthropic C# SDK accepts the resulting list as the `Content` of a `BetaAssistantMessageParam`, which is then added to `messages`. Since every block is rebuilt from its JSON, thinking blocks and compaction blocks survive unchanged. `Select` and `ToList` come from `System.Linq`.

```csharp
using System.Linq;
using Anthropic.Models.Beta.Messages;

messages.Add(new BetaAssistantMessageParam { Content = resp.Content.Select(b => new BetaContentBlockParam(b.Json)).ToList() });
```